`voyage-2` is the Voyage AI embedding model that the Claude Cookbook's Contextual Retrieval guide (September 2024) uses for document chunks. The `_embed_and_store` method of the guide's Python `VectorDB` class sends chunks in batches of 128, collects the returned embeddings, and reports progress through a tqdm progress bar. Here `self.client` is a `voyageai.Client`.

```python
batch_size = 128
with tqdm(total=len(texts), desc="Embedding chunks") as pbar:
    result = []
    for i in range(0, len(texts), batch_size):
        batch = texts[i : i + batch_size]
        batch_result = self.client.embed(batch, model="voyage-2").embeddings
        result.extend(batch_result)
        pbar.update(len(batch))
```